**Design note: where to put restrictions on a Claude browser agent**

This note is for an agent built on the browser toolset in the Anthropic Python or TypeScript SDK, which is in beta. The agent uses a driver, the class that operates the browser, and it will run on a browser that is not a throwaway. Restrictions can live in three places.

**The URL policy.** This is the check the SDK applies to URLs for `navigate`. It exists only if you write it, since the SDK checks no URL otherwise. Write the policy before the first run on a non-throwaway browser.

**The browser profile.** Run the driver with a profile that isn't signed in to any account whose data or actions you wouldn't give to Claude. This is also a precondition for running on anything other than a throwaway browser.

**An `execute` override.** A driver subclass can override `execute` and call the parent's version. Code placed ahead of the parent call sees the input once the URL policy, the file policy, and `confirm` have run. It can refuse the call by raising `ToolError` in Python or throwing `ToolError` in TypeScript.

The ordering matters when the override edits input. Consider a hook that rewrites the destination of a `navigate` call. The URL policy examined the address Claude asked for, and the hook then replaced it. Because the SDK doesn't recheck input altered there, the replacement address goes on to the browser without passing the policy. Any validation of a rewritten value has to be done in the hook itself, which can raise or throw `ToolError` when the value is unacceptable.